**New to this! I'd love a one-liner that has Claude Code summarize my README quickly and doesn't stop to ask permission. What would it look like?**

Use this command:

```bash
claude --bare -p "Summarize README.md" --allowedTools "Read"
```

Each part has a job. `-p` runs the prompt non-interactively. `--bare` shortens startup by skipping auto-discovery of things like hooks, skills, MCP servers, and CLAUDE.md. `--allowedTools "Read"` approves the Read tool in advance, which lets the call finish with no permission prompt.

There is one step to take first: set the `ANTHROPIC_API_KEY` environment variable to a key created in the Claude Console. Your subscription login isn't used in bare mode, so being signed in to Claude Code is not enough for this command.